An ecologist studying soil microbes needs taxonomy records and related publications from NCBI, and none of the single-database skills she sees in the Claude Science catalog is dedicated to them. The fallback is the `biopython` (Bio.Entrez) skill, one of the multi-database Python toolkits that Claude can load in Claude Science.

It covers all NCBI Entrez databases: PubMed, Gene, Nucleotide, Protein, SRA, Taxonomy, Assembly and BioProject. Anthropic's product guide says to use it for anything that lives behind NCBI E-utilities and isn't covered by a more specific skill.

That condition decides the choice. Her Taxonomy and PubMed requests suit `biopython`. If she later wants to look up a gene by symbol or ID for its RefSeqs or GO terms, the more specific `gene-database` skill, which queries NCBI Gene / Datasets, already covers that job.